**Q: If two diligence handoffs name the same counterparty, does the closing-checklist skill collapse them into one row and keep the newer one?**

Neither happens automatically. The closing-checklist skill in Anthropic's corporate-legal plugin (claude-for-legal repository) de-duplicates on counterparty plus action type, not on the freeform item name, so a Dunmore consent and a Dunmore release remain separate items. When two handoffs do match, their fields are merged instead of overwritten: if one populated `guarantor` and a later one populated `notice_deadline`, the row carries both.

Claude is also told to preserve every field the upstream skill populated. "Dunmore consent required, with replacement guaranty condition and 30-day notice" should appear with all three elements (consent, guarantor, notice), and should not shrink to "Dunmore consent to change of control."